A business rule that reads "named, not run" early in verification is expected, because no tests have executed yet. After a rewrite or a reimagine, the code-modernization plugin for Claude Code maps rules to tests, and it can use actual results only after the suite is re-run and the result folder is supplied:

```
python3 "${CLAUDE_PLUGIN_ROOT}/scripts/trace_rules.py" $system --module <module> --results <the module's result folder>
```

The earlier pass omits `--results`. Here `$system` is the system name, and both passes of `trace_rules.py` are part of the plugin's `modernize-verify` command.